The placement exemption for Claude API per-message effort (beta `mid-conversation-output-config-2026-07-01`) is conditional. A `role: "system"` message with `content: []` and `output_config: {effort: ...}` is accepted at any position only while it stands alone. Next to a system message that carries content, both must obey the normal rules for mid-conversation system messages: follow a `user` message (or an `assistant` message ending in server-tool use), be last in `messages` or be followed by an `assistant` turn, and never occupy `messages[0]`.